A freelance copy editor reviews two unrelated sites, one for a vet and one for a law office, and notices identical small flourishes on both, down to the little arrows on the buttons.

The frontend-design skill from Anthropic's claude-plugins-official repository calls this "template chrome," a trait of AI-generated design that appears whatever the subject. It lists six items:

- a tracked-out ALL-CAPS eyebrow label above every heading;
- meta strings joined with middle dots ('A · B · C');
- labels built as 'WORD — fragment' with a spaced em dash;
- tinted near-black (#0B0B0B, #111) standing in for black;
- a monospace face for small data labels;
- a '→' appended to link and button text.

Such details are legitimate for some briefs, the skill says, but they are defaults rather than choices, and Claude is told not to spend an open decision on them.